**HTTP 403 when revoking a Claude API key**

Status 403 is shared by both endpoint-specific errors that can answer an attempt to permanently revoke an API key in the Claude API, so the status alone doesn't tell them apart. The general HTTP errors that any method can return are possible as well. For Revoke API Key (`POST /v1/organizations/api_keys/{api_key_id}/revoke`), the two specific codes are `sandbox_egress_restricted` and `api_key_requester_unconfirmed`.